Lena, a freelance consultant, is about to rework a fitness studio's automated message sequences with an AI assistant. Before she begins, she wants to see what the operations on those sequences are called, so she can recognize them when they come up.

The studio's sequences are Attentive journeys, automated programs with steps and branches. The Attentive MCP server connects the studio's Attentive account to Claude and other AI assistants, and the journey tools on its Claude marketplace listing include:

```
create_journey
create_journey_draft
add_journey_node
delete_journey_node
archive_journey
delete_journey
get_journey
```

Two distinctions show up in the names. There is one tool for creating a journey and another for creating a journey draft, and `archive_journey` is separate from `delete_journey`. For live programs, the server instructs the assistant to request Lena's confirmation before changing them.